**Practice set: choose the Claude prompt cache duration**

For each workload, pick the 5-minute default, the 1-hour duration (written at a higher price), or a 5-minute cache kept warm by keep-alive requests, which are extra requests that refresh it during pauses. Guidance that names a model outranks guidance for any model.

1. A refactoring agent on Claude Opus 5.5 runs tool calls back to back.
2. A booking chat on Claude Haiku 5.5 has 3 gaps in 20 lasting 10 to 20 minutes, and none over an hour.
3. A lab assistant on Claude Sonnet 5.5 waits about 45 minutes before every turn.
4. An email-style helper on Claude Haiku 5.5 sees 7 of every 10 pauses longer than 5 minutes continue overnight.

**Answers**

1. *5-minute default.* It suits turns seconds apart on every model. Without pauses, Anthropic measured it about 15% to 18% below the 1-hour setting on Opus 5.5 (about 19% on Sonnet 5.5).
2. *1 hour.* The any-model rule applies once about 1 gap in 20 or more falls between 5 minutes and an hour and few run longer. Keeping warm can be cheaper on Claude Fable 5.2, Fable 5.1, Opus 5.5 and Sonnet 5.5, but Haiku 5.5 reads at the standard 0.1x the input price, double the 0.05x of Opus 5.5 and Sonnet 5.5, so it follows the any-model rules.
3. *1 hour.* On Sonnet 5.5 and Opus 5.5, keep-alive requests cost over 50% more at 45-minute pauses before every turn, and a few percent more at 6-minute pauses.
4. *5-minute default.* Seventy percent passes the threshold of about 60%. Such gaps expire both durations, and the 1-hour setting would re-write the prefix at its higher price.